**Reasons over MUSTs when writing a skill**

Telling a model why something matters is preferred to piling heavy-handed MUSTs into a skill's instructions. A skill should also be kept general, "not super-narrow to specific examples", and written with theory of mind. The first version is only a draft, to be reread with fresh eyes and then improved. This guidance appears under the heading "Writing Style" in skill-creator, the skill for creating and iteratively improving skills that Anthropic publishes in its anthropics/claude-plugins-official repository.